**Case study: a Claude Tag Bundle for a team that keeps creating repositories**

A platform team at a Claude Enterprise organization opens a new service repository in its GitHub organization `acme-services` every few weeks. It also depends on two reference repositories in `acme-docs` that Claude Tag should read and never change. All of them are on github.com. The team manages its Bundle with the Claude Tag API, which is in beta.

A Bundle separates repository access into a write access list and a read-only list, and the team fills both:

```json
{
  "repositories": ["acme-services/*"],
  "read_only_repositories": ["acme-docs/handbook", "acme-docs/schemas"]
}
```

The Java developer on the team sees the second field as `readOnlyRepositories`, as a PHP developer would. In C# and Go the fields are `Repositories` and `ReadOnlyRepositories`.

**Why the wildcard suits the services.** `acme-services/*` stands for every repository that the GitHub App reaches in that organization, and that includes ones it comes to reach after the entry is saved. No edit is needed per new service. The consequence is that each newly reached repository gets write access through the Bundle without anyone adding it, which the team accepted deliberately.

**Why the references are spelled out.** `acme-docs/*` can't go in the read-only list. That list takes one form only, `owner/repo`, naming a single github.com repository. Wildcards and GitHub Enterprise entries (`host/owner/repo`, `host/owner/*`) belong to the write access list alone. A third reference repository will mean a third entry.

**A surprise at review time.** A colleague fetched the Bundle object, `beta_claude_tag_bundle`, to confirm the grants and found only the name, description, and instructions. The object doesn't hold the access that a Bundle grants.